# Worked example: three Claude Tag replies after a reinstall

Priya is a Slack workspace admin at a company on a Claude Team plan. She has just reinstalled the Claude app in her workspace and checks Claude Tag by mentioning `@Claude` in a channel. A reaction plus a normal reply would tell her the reinstall worked.

**First reply.** Claude answers "This workspace isn't set up for Claude Tag yet." After a reinstall, that message means the workspace must be paired with the Claude organization again. Pairing requires an organization on a Team or Enterprise plan, which hers is, so Priya runs `@Claude connect` and the pairing flow is completed.

**Second reply.** In `#support`, a colleague asks Claude for a summary and gets a notice instead: "The legacy Claude in Slack bot is retired effective October 5, 2026 and no longer responds in channels." This notice appears in a paired workspace, so pairing is no longer the issue. Either the channel or the workspace has **Claude Tag version** set to **Legacy (disabled)**.

An admin of the Claude organization opens `claude.ai/admin-settings/claude-tag` and checks in this order:

1. The **Advanced** tab of the channel's page shows **Inherit**.
2. The **Advanced** tab of the workspace's page shows **Legacy (disabled)**.

**Inherit** works only when the workspace, or the **Slack** page above it, is set to **New**. The admin sets the workspace's version to **New**.

**Third reply.** The next mention in `#support` gets an answer from Claude.